**Idle timeout and multi-stream loading in the Zoom Video SDK for Linux**

Forty minutes is the default idle timeout for a session joined through the Zoom Video SDK on Linux. To remove the timeout altogether, a developer assigns 0 to `sessionIdleTimeoutMins`, which counts in minutes. Automatic loading of multiple streams is a separate bool, and its identifier carries a transposition that C++ code has to reproduce: `autoLoadMutliStream`. Both settings live in the `ZoomVideoSDKSessionContext` struct.

```cpp
void configure(ZoomVideoSDKSessionContext& context) {
    context.sessionIdleTimeoutMins = 0;  // never time out
    context.autoLoadMutliStream = true;
}
```